**Getting structured JSON from Claude through tool use**

An application that needs machine-readable output from Claude can get it through tool use, the API feature in which you describe tools and Claude responds by calling them. Each tool definition has a `name`, a `description` and an `input_schema`. The Claude Cookbook recipe "Extracting structured JSON using Claude and tool use", published April 3, 2024, writes the output shape it wants into that `input_schema`. When Claude calls the tool, the arguments it supplies are the JSON, which is easy to parse and use for jobs such as sentiment analysis, text classification and characteristic extraction.

In the recipe's sentiment and classification examples, written with the Anthropic Python SDK, the prompt encloses the input in XML tags such as `<text>` or `<document>` and then names the tool outright. Neither example passes a `tool_choice` parameter. Here `tools` holds a definition named `print_sentiment_scores` and `text` is the input string:

```python
from anthropic import Anthropic

client = Anthropic()
MODEL_NAME = "claude-haiku-5-5"

query = f"""
<text>
{text}
</text>
Use the print_sentiment_scores tool.
"""
response = client.messages.create(
    model=MODEL_NAME, max_tokens=4096, tools=tools, messages=[{"role": "user", "content": query}]
)

json_sentiment = None
for content in response.content:
    if content.type == "tool_use" and content.name == "print_sentiment_scores":
        json_sentiment = content.input
        break
```

Reading the answer means walking through `response.content` until an item has the type `"tool_use"` and the name of the tool you defined. Its `input` attribute is the result, and the loop stops there. Because the variable begins as `None`, the code can tell afterwards that no matching call arrived and print a fallback message, which in the sentiment example is "No sentiment analysis found in the response."